# Spot the Bug: Four `ant` Snippets That Need Repair

All four items use the Anthropic CLI (`ant`) against the Claude API. Subcommands with the `beta:` prefix set the matching `anthropic-beta` header automatically.

**1. A session override.** The stdin body of `ant beta:sessions create` sets `system: "@./prompt.txt"` inside its `agent` object.

*Repair:* `agent.system` is a nested nullable string that a stdin body cannot fill from a file, so the API receives the path. Supply the object through the flag, with the real agent ID:

```sh
--agent '{type: agent_with_overrides, id: ..., system: "@./prompt.txt"}'
```

**2. A reply extractor.** A script calls `ant messages create --model claude-opus-5-6` and reads the text of whichever content block comes first.

*Repair:* Block one of a `claude-opus-5-6` response can be thinking. Filter on the block type:

```sh
--transform 'content.#(type=="text").text' -r
```

**3. An upload.** A developer prefixes the `--file` value on `ant files upload` with `@`, believing that every local path requires it.

*Repair:* Flags that natively take a file path accept a bare one:

```sh
ant files upload --file ./scan.pdf
```

**4. An unattended sync.** A job with no terminal runs this Claude Managed Agents command (`ant` 2.18.0 or later) and expects the resources to change:

```sh
ant apply agents/summarizer.md environments/cloud.yaml
```

*Repair:* In this form the command prints its plan and asks (y)es / (n)o / (d)etails before creating or updating anything, and that prompt needs a terminal. Without one, `ant apply` prints the plan and exits unless `--yes` is passed. A coding agent adds `--yes` only after its user has seen the plan and approved it.